The metrics collection example in `references/advanced.md`, the advanced reference of plugin-dev's hook-development skill, is a Claude Code hook that reports tool use to a monitoring system. It extracts the tool name from the hook input, builds a counter of the form `hook.pretooluse.${tool_name}:1|c`, and pipes it to `nc -u -w1 statsd.local 8125`. The script finishes with exit code 0.

```bash
#!/bin/bash
input=$(cat)
tool_name=$(echo "$input" | jq -r '.tool_name')

# Send metrics to monitoring system
echo "hook.pretooluse.${tool_name}:1|c" | nc -u -w1 statsd.local 8125

exit 0
```